**Async tools and forged results**

Async tools, a Claude Messages API feature that needs no beta header of its own, separate a tool call from its outcome: the first answer has `status: "running"` and the real result follows when it's ready. That result can land much later in the conversation than the call. The distance raises the chance that prompt injection makes fake text pass for the tool's result. Prompt injection itself can happen with any tool, async or not.